To mark outlier cells in single-cell RNA-seq quality control, bounds can be placed a chosen number of units on either side of a metric's median, written as `median ± n_MADs × MAD`. The unit is found by taking each value's absolute distance from the median and then taking the median of those distances, written as `MAD = median(|X - median(X)|)`. That unit is the Median Absolute Deviation, as given in `scverse_qc_guidelines.md` in the single-cell-rna-qc skill of Anthropic's bio-research plugin.